The volunteer who runs a community choir's PHP site has a rehearsal-question bot whose messages are plain arrays. Having read that each role now has a message class of its own, she wonders whether the arrays must be rewritten, or whether the role key can go.

In the Claude API's PHP SDK for API version `2026-10-21`, array messages don't change, and they still need their `'role'`:

```php
['role' => 'user', 'content' => 'When is the next rehearsal?']
```

The role is best written as a string. An array whose `'role'` is a `Role` enum case still works, but PHPStan now reports it.

If she prefers objects later, `UserMessageParam`, `AssistantMessageParam`, and `SystemMessageParam` are in the `Anthropic\Messages` namespace, and the beta classes are in `Anthropic\Beta\Messages`. `UserMessageParam::with('When is the next rehearsal?')` takes no `role` argument.